**Q: Our Claude usage invoice went up and my manager wants to know what drove it. Can I get a breakdown? We're on sales-assisted Enterprise.**

Check Organization settings > Billing and find the usage invoice in question. On a sales-assisted Claude Enterprise plan, if "View detail" appears next to that invoice, clicking it shows your usage split by product and by model, which lets you see where the consumption came from. You can also download it as a PDF or as a CSV file to share with your manager or analyze further. If the invoice has no "View detail" next to it, or the numbers still leave questions, talk to your Anthropic account manager.